**Claude Code just printed "Called slack 3 times" with no details. How can I see what it really did?**

Open the transcript viewer with `Ctrl+O`; the same key toggles it off again. The viewer shows detailed tool usage and execution, and each assistant message carries a timestamp and the model that was used.

It also expands lines that Claude Code collapses by default. MCP calls are one example, and they normally appear as a single line like `Called slack 3 times`. Messages from your other sessions are another, normally shown as a one-line `Message from @<sender>` preview. If you use fullscreen rendering, press `?` inside the transcript viewer to list the shortcuts available there.